By default, a JSON Web Token presented to a federation rule needs an `aud` claim equal to the audience Anthropic expects for that issuer. A rule can replace this default with a value of its own, which has to match `aud` exactly, or match any one element when the claim is an array. The overriding value appears as `audience` under `match` in the `anthropic_federation_rules` data source of the Anthropic Terraform provider.